For a voice-controlled kitchen timer, a developer wants plain answers with no reasoning step. He keeps a hand-written list in his code of which Claude models allow that, and has to revise it whenever he tries another model.

The list need not be maintained from memory. Whether a Claude model can run without thinking, the reasoning step he wants to skip, can be checked through the Models API. Thinking configuration is set out per model, so a setting that suits one model should be verified before it is reused on another. The page `https://platform.claude.com/docs/en/build-with-claude/thinking.md` gives the configuration for each model, says which models can run without thinking and shows how to perform the Models API check. He can fetch it as Markdown:

```bash
curl https://platform.claude.com/docs/en/build-with-claude/thinking.md
```